The weather tool that Yuki's travel-planning app calls comes with its own small visual panel, a forecast widget. Her app currently prints plain text for the tool, and she would like to draw the widget in its place.

The TypeScript Agent SDK has a method for this on the `Query` object that `query()` returns. `readMcpResource(serverName, uri)` reads one MCP Apps `ui://` resource from a connected MCP server, so that an application can render a tool's widget.

```typescript
const resource = await q.readMcpResource("weather", "ui://weather/forecast");
```

Here `weather` is the name of Yuki's connected server and the second argument is the address of its widget resource. The promise resolves with an `SDKControlMcpReadResourceResponse`, and the rendering is up to her application. The method is in alpha, and it requires TypeScript Agent SDK v0.3.280 or later.